**Q: I built a client wrapper that stamps the Linked billing beta header on all our Claude API traffic, because I figured it was mandatory everywhere. Was that necessary?**

It wasn't. Linked billing, the feature that lets a customer's Claude organization pay for your app's usage, is in beta on the Claude API, and its beta header is:

```
user-profiles-billing-2026-10-01
```

The requirement is narrow: a request needs that header only if it sends `billing_policy`. Calls without `billing_policy` don't need it, so your wrapper can attach the header conditionally. Because this belongs to the Claude Platform OAuth beta, endpoints, parameters and behavior can change before the beta ends.